The Claude Agent SDK gives developers tools to build their own agents on the same machinery that runs Claude Code, Anthropic's agentic coding tool, instead of maintaining a homegrown loop. Anthropic released it to let teams build on top of the Claude Code harness. For a lot of teams, Anthropic says, this is when agents became practical: the harness arrived already tuned for Claude, came with infrastructure primitives, and kept improving as Claude Code did.